**Q: gl-recon skill in GL Reconciler: single trade date only?**

It isn't limited to one date. The `gl-recon` skill, part of the GL Reconciler plugin for Claude, reconciles the general ledger to the subledger for either a trade date or a period. Matching happens at the position level or at the transaction level. Mismatches between the two ledgers, called breaks, are surfaced, and each break is classified by its likely cause. The skill is intended for daily or month-end reconciliation. Its classification gives a likely cause only; following a break back to the specific originating entry is the job of another skill in the same plugin, `break-trace`.